Marco maintains an issue-triage assistant for an open source project and runs the whole thing with Docker Compose. He wants its scripts to call GitHub without holding the real token, and he needs the shortest path to switch that on.

For self-hosted Claude Managed Agents, this takes the egress gateway, `cma-egress`, the proxy that puts real credential values into sandbox requests. It is off by default. From the directory that holds `docker-compose.yml`, Marco adds two lines to `.env` and starts the stack:

```bash
echo 'CMA_EGRESS__ALLOWED_HOSTNAMES=api.github.com' >> .env
echo 'COMPOSE_FILE=docker-compose.yml:docker-compose.egress.yml' >> .env
docker compose up --build -d
```

The first line names the hosts that the gateway connects to. More hosts go on that same line with commas between them. The second line loads the gateway's Compose file along with the main one.